`interview.md` is a reference file inside the launch-your-agent skill, a Claude Code skill published in the GitHub repository anthropics/launch-your-agent. It lives at `.claude/skills/launch-your-agent/references/interview.md` and explains how the skill converts a short, iterative interview with a technical founder into a concrete, launchable configuration for Claude Managed Agents (CMA). The file is written as a companion to `cma-primitives.md`, which serves as the inventory of what can be configured.